The MCP SDK Working Group governs only the official SDKs of the Model Context Protocol (MCP). Third-party and community SDKs are explicitly out of its scope. The boundary is the modelcontextprotocol organization on GitHub (github.com/modelcontextprotocol): an SDK that lives outside that organization is not governed by this group.